**Why a model-only entry gets no second attempt in C#**

Consider a non-streaming retry of a Claude refusal that carries a credit token and returns a 400 error, where the fallback entry names only `model`. In C#, no resend follows, since the one extra attempt without the token is reserved for entries that have additional fields. In Go and PHP, the same retry is sent once more without the token before any error is raised. The difference lies in each SDK's implementation of the client-side refusal fallback middleware (beta).